**Structured outputs (Claude Agent SDK)**

Structured outputs are the Claude Agent SDK feature that returns typed JSON responses from the agent. One caveat applies when they are combined with partial message streaming, the mode in which the SDK yields incremental events as text and tool calls are generated (`include_partial_messages` in Python, `includePartialMessages` in TypeScript). In that mode the streamed JSON is unvalidated: it comes as a tool call's `input_json_delta` chunks. The validated result is held only by the final `ResultMessage.structured_output`.